A crossword-hint app already stores the `usage` object from each Claude API response, but its developer has only ever charted two totals, tokens in and tokens out. She wants a finer breakdown before deciding what to trim. Two fields provide it, provided the response carries them.

The first is `usage.output_tokens_details.thinking_tokens`. It meters thinking spend directly, so the tokens that went to the model's reasoning become a measured line item. The second is `usage.iterations`. When a request runs a server-side step such as compaction, that step's tokens are itemized there, and she should sum the iterations instead of reading the top-level counts alone.

Neither field is guaranteed on every response, so her analysis script checks for presence first and uses each one wherever it appears in a representative day of logs.